E08 is the ICD-10 diagnosis category for diabetes due to an underlying condition, and the ICD-10 connector in Claude can list the codes inside it. A user asks, for example, "What ICD-10 codes exist in the category E08 for diabetes due to underlying condition?" The same approach lists the codes of other diagnosis categories. The connector's `get_by_category` tool navigates diagnosis codes by 3-character category, such as E11 for Type 2 diabetes, or by single-letter chapter, such as E for endocrine diseases, using the 2026 code set.